**V2 session API of the TypeScript Agent SDK: support status**

The V2 session API of Anthropic's TypeScript Agent SDK (`@anthropic-ai/claude-agent-sdk`) is no longer supported. Version 0.3.142 removed three functions, `unstable_v2_createSession`, `unstable_v2_resumeSession` and `unstable_v2_prompt`, together with two types, `SDKSession` and `SDKSessionOptions`. Reference material for the API is still kept, but only for developers who maintain code on Agent SDK 0.2.x or earlier.